Metabase appears in the Claude Marketplace as a plugin listing at claude.com/marketplace/plugins/metabase. Its short description reads "Query and explore your Metabase data". According to the listing, users can search tables and metrics, explore field values, and either construct queries or run them against their data. The page carries an "Add to Claude" link.